The clinical-note-extract skill, from the healthcare plugin in Anthropic's anthropics/healthcare repository, gives every null value in its review table one of three statuses that state the reason: `not mentioned`, `unclear` or `redacted`. Its sample table shows that a redacted field still has a span (the verbatim text from the note) containing the redaction marker, while a not-mentioned field has none:

```
| variable | value | assertion | span | status |
|---|---|---|---|---|
| dlco_percent_predicted | *(null)* | — | — | not mentioned |
| smoking_status | *(null)* | — | "tob: [REDACTED]" | redacted |
```